Claude for Financial Advisors is an Anthropic plugin, published in the GitHub repository `anthropics/claude-for-financial-advisors`. It gives financial advisors a set of ready-to-run workflows for Claude Cowork. Those workflows draw live data from the tools the advisor's firm already uses, reaching them through third-party connectors. The advisor skills and the connectors come bundled together, so one install delivers both.